The token that Resumable Messages return for a paused turn can be held and sent back, but not read. In this Messages API beta on select models, the client passes the resumption token along with the complete blocks in a later request, and the turn continues from where it stopped. Because the token is opaque, the output inside it is unreadable to whoever holds it.